**Getting rid of automatically copied sessions**

To clear out sessions that Claude Desktop on third-party (3P) copied automatically from an earlier third-party configuration, go to **Settings > Import & export**, find the copy in **Import history**, and click **Remove**. The projects that came with those sessions go too, and the automatic copy doesn't repeat afterward. Starting with 20.24353.0, a project where you began a chat, task, or Code session survives the removal, while deleted projects lose their memory notes with them.